A product manager at a small logistics company spends her day in the team's issue tracker. She wants to ask an AI agent a question about a ticket and read the answer on that same ticket, without opening a separate chat window.

If her tracker is Linear, the Linear × Claude Managed Agents quickstart does this. It lives in `managed-agents/linear` of the anthropics/claude-quickstarts repository on GitHub. Claude Managed Agents are agents that Anthropic runs, with server-side sessions and sandboxed tools, and the quickstart is a runnable bridge between such an agent and Linear.

She has two ways to bring the agent in. She can `@mention` the Claude Managed Agent in a Linear issue, or she can assign the issue to it. Either way, the reply arrives as a comment on the issue.